A connector that reaches `mcp.slideworks.io` and a skill called `slideworks-deck` come packaged together in one Claude marketplace plugin. These two items make up the listed contents of Slideworks, a plugin for creating PowerPoint presentations. The connector shares the plugin's name, Slideworks, while the skill has its own hyphenated identifier.